**Library evaluation: will this OpenID Connect client work for signing in with Claude?**

A generic client library is a reasonable starting point, since signing in with Claude (currently a Beta Service that can change) follows OpenID Connect Core 1.0 for its flow and ID token and OpenID Connect Discovery 1.0 for its discovery document. Four capabilities decide whether a candidate fits.

**Configurable signature algorithm.** OpenID Connect defaults to RS256, but these ID tokens use ES256 unless the app is switched to RS256 in the Claude Console. The library must let you accept only the algorithm that the app is set to, except during a switch.

**Separate validation for refreshed tokens.** When a refresh's scopes include `openid`, the response carries a new ID token with the same `sub`, the per-app identifier for the person's Claude account. That token drops `amr`, `auth_time`, `email_verified` and `nonce`. A library that insists on a `nonce` match for every ID token fails here, so confirm that the check can be skipped after a refresh, as it must be. Typed claim models should mark all four as optional.

**No dependence on forced reauthentication.** An app can't require the person to sign in again. A library feature built on that idea has nothing to rely on.

**Pushed authorization requests (PAR), if wanted.** RFC 9126 support is optional, so a library without it still qualifies. The choice changes how one mistake appears. Requesting a scope that isn't allowed for the app yields `invalid_scope` from the PAR endpoint, as it does from the token endpoint. A standard authorization request with that scope stops on an error page and never redirects. In both cases, turn the scope on from the app's **Permissions** tab or remove it from the request.